Over time, AI affects one part of a creative practice more than the others: how the person behaves as a working creator. Claude Academy's "AI Fluency for Creative Work" course treats that behavior as a layer of practice in its own right, separate from the Product and Process layers. In the course's Description and Discernment lesson, the name for this layer is Performance.